# Timeline of an assisted loan application in the Zoom plugin's example

The Form Completion Assistant use case, part of the partner-built Zoom plugin in Anthropic's knowledge-work-plugins repository, traces one Zoom Cobrowse SDK session in which a support agent sees the customer's form live and guides them through it.

1. The customer opens a four-step loan application.
2. Confused at Step 2, the customer clicks "Need Help?" and receives a PIN (123456 in the example).
3. The customer calls support and says, "I need help with loan application".
4. The agent opens a case and enters the PIN, which joins the agent to the session.
5. The agent now sees Step 2. The SSN and date of birth fields are masked, and everything else is visible.
6. Using the pen tool, the agent highlights the SSN field and says, "Enter your SSN".
7. As the customer enters it, the agent sees only `***-**-****`.
8. The agent highlights the date of birth field: "Now your date of birth".
9. The customer completes Step 2, moves to Step 3 and finishes the form.
10. After the form is submitted, the customer thanks the agent and the session ends.

The agent's highlights are annotations that appear on the customer's screen. The use case styles them like this:

```css
.agent-highlight {
  border: 2px solid #0e72ed;
  box-shadow: 0 0 8px rgba(14, 114, 237, 0.6);
}
```

The agent can also see validation errors in real time. A `"blur"` listener, attached to the form with `true` as its third argument (capture mode), checks `e.target.validity.valid` and adds the class `valid` or `invalid` to the field, which lets the agent offer guidance on a bad entry.